**Q: Once I've told it which CRM is the book of record, Claude saves that preference for next time on its own, doesn't it?**

No, you save it yourself. After you name a book of record (the system to treat as authoritative for a household's data), the `pre-meeting` skill in Anthropic's Claude for Financial Advisors plugin tells Claude to offer this line:

```
For the [household] household, treat [system] as the book of record for [data type]. Don't ask me to choose again for this household.
```

You paste it into Settings → General → Instructions for Claude so you aren't asked again next session. Claude can't write those settings, and the skill tells it never to offer to save the choice itself or claim that it has.